**Someone handed me this Python Inference hooks server. Could you explain why it reads a body it never uses, and what the `protocol_version` line does?**

```python
from http.server import BaseHTTPRequestHandler, ThreadingHTTPServer


class VerdictHandler(BaseHTTPRequestHandler):
    protocol_version = "HTTP/1.1"

    def do_POST(self):
        self.rfile.read(int(self.headers.get("Content-Length", 0)))
        verdict = b'{"action": "allow"}'
        self.send_response(200)
        self.send_header("Content-Type", "application/json")
        self.send_header("Content-Length", str(len(verdict)))
        self.end_headers()
        self.wfile.write(verdict)


ThreadingHTTPServer(("", 8000), VerdictHandler).serve_forever()
```

The `self.rfile.read(...)` call drains the request body, which matters because conversation transcripts can be megabytes. Setting `protocol_version = "HTTP/1.1"` keeps the connection open between verdicts. The remaining lines send status 200, set `Content-Type: application/json` and `Content-Length`, and write the allow verdict.

This is a starter AI security server for Inference hooks, a Claude Enterprise-only feature. It allows everything, signed or unsigned, so it needs signature verification before enforcement.